**Reading, writing and withdrawing policy attestations on user profiles (Go, beta)**

Withdrawing a policy attestation on a beta user profile meant setting its value to null, while any other value was an object. Both reads and writes of the `policy_attestations` field needed an explicit beta value in anthropic-sdk-go 2.19.0, released 2026-12-07, although the eligibility list methods supplied it without help from the caller. The value that the Anthropic Go SDK required was `platform-efs-attestation-2026-11-05`.